On a wine-pairing app's test suite, a prompt change that only reordered two paragraphs dropped the score sharply. The developer, who uses the Claude API, has blocked out the week to work out why the model reacts so strongly to ordering.

The first suspect should be the eval, meaning the test cases together with the code that runs and scores them. In practice, the most surprising eval results usually turn out to be bugs in the eval instead of facts about the model. An hour of auditing up front routinely saves days of chasing phantom differences.

That hour goes to the eval health checklist: confirm the eval runs on a few cases, then examine the cases, the harness that runs them, the grader that scores them and the cost and latency measurements, working from the actual code, config and data.